**Decision guide: matching a task to Claude's May 1, 2024 offerings**

Anthropic's announcement of the Claude Team plan and the Claude iOS app tied each product to particular kinds of work. This guide sorts those claims by need.

**If the work involves long or complex material,** the relevant feature was the Team plan's 200K context window, the span of material the model can consider at once. Anthropic named three uses for it. One was processing long documents, with research papers and legal contracts as examples. Another was discussing complex topics, such as financial forecasting and product roadmapping. The third was sustaining multi-step conversations, such as customer support inquiries and project planning discussions.

**If a group already relies on Claude Pro,** moving to Team kept those features. The Team plan includes everything in Pro, among it priority access during high-traffic periods, early access to new features and greater usage rates.

**If the work happens on the go,** the iOS app was the product aimed at it. Early testers, as reported by Anthropic, found it exceptional for brainstorming ideas on the go, for quick answers to questions, and for analyzing real-world scenes and images.

**If the need is citations, integrations or shared iteration,** these were still ahead on launch day. Anthropic said it would release them in the coming weeks: citations from reliable sources to verify AI-generated claims, integrations with data repositories like codebases or CRMs, and iterating with colleagues on AI-generated documents or projects.